**How to get interleaved thinking on Claude Opus 4.5 or Claude Haiku 4.5**

Interleaved thinking lets Claude reason about a tool result before it makes its next tool call. Claude Opus 4.5 and Claude Haiku 4.5 have the feature only in beta, so Messages API requests to them need extra setup.

1. **Confirm that the platform lists your model.** Claude Models on Google Cloud (Google managed) and Microsoft Foundry (hosted on Anthropic) both offer the beta through the Messages API for Claude Opus 4.5 and Claude Haiku 4.5. Microsoft Foundry (hosted on Azure) lists it only for Claude Haiku 4.5.

2. **Use extended thinking.** Extended thinking is a deprecated thinking mode, but these two models interleave only when it is in use.

3. **Send the beta header.** A beta header gives a request access to experimental features and new model capabilities before they join the standard API. The one for this feature is:

```text
interleaved-thinking-2025-05-14
```

4. **Keep both pieces together.** On Claude Opus 4.5 and Claude Haiku 4.5, extended thinking without the beta does not produce thinking between tool calls, and neither does the beta without extended thinking.

The header requirement covers exactly these two models on the Messages API. For a model where interleaved thinking has the status Available, such as Claude Haiku 5.5 on any of the three platforms above, the feature is part of adaptive thinking and is on by default in the Messages API, with no beta header listed as required.